Silence after posting a pull request review means the post worked, according to a slash command in the anthropics/claude-cookbooks repository. Because `gh pr review` prints nothing when it succeeds, an empty result is no reason to try again, and Claude is instructed to run the call only once without retrying. The instruction comes from `.claude/commands/review-pr-ci.md`, which defines the `review-pr-ci` command for CI/automated use.